`thread_not_found` is the error code, delivered with a 404 status, that the Claude Messages API returns to a continue request when it can no longer continue a message thread. Message threads are the beta feature that holds a conversation on the server briefly. Recovery is called a replay. Send a fresh request with `"thread": {"type": "create"}` that contains the whole conversation, the messages you were trying to add, `system` and `tools`. Later turns then continue from that request's response `id`.